`helm uninstall` is used only when the instructions for running setup again call for it, after a Claude Enterprise MCP tunnel's Helm install fails with a hook error. First read the setup Job's log and correct the error:

```bash
kubectl -n mcp-tunnel logs job/mcp-tunnel-setup
```

Then run setup again. Leave the `mcp-tunnel` Secret and its namespace in place, because the Secret can hold a certificate authority (CA) that is already on the tunnel. Substitute your install name if it isn't `mcp-tunnel`.